An operations lead at a fan club agency has found a listing that promises form building inside a Claude chat, and before announcing it to the team he wants to know what the company must already have in place.

Two things are required to use the Ninout connector for Claude. The first is an account on one of the services that run on the Ninout platform: Ask One, CREATIVE SURVEY, or Fan Fan Fan. Any one of the three is enough. The second is a contract for the Ninout MCP option. An account alone does not satisfy the requirement, so his team's existing Fan Fan Fan login covers only half of it.

His checklist is short: confirm the account, confirm that the Ninout MCP option is under contract, and then add the Ninout connector to Claude from its marketplace listing.